When an orchestrator and its specialists are collapsed into one model, their logic needs new homes. Anthropic's October 22, 2026 article on folding subagents assigns them this way: validation, approval gates and mid-conversation needs like memory lookup go into tools, while step ordering and domain procedure go into skills. Rule-catalog code that rewrote the plan can be dropped, since the model picks each step. Code keeps two jobs: loading anything cheap and nearly always relevant (an entity resolution step, for example), and the mechanical work inside tools, namely payload construction, stream parsing and resuming a clarification. This division is part of Anthropic's single agent loop design.